**A sudden drop on the token chart**

Amara monitors a market-research agent built on the Claude API. After a teammate's change, its context size falls from six figures to a few thousand tokens in one turn, and she suspects lost history.

The change added the `compact_20260112` context edit with the beta flag `compact-2026-01-12`, so the drop is expected. This is compaction: past a token trigger, a model-generated summary replaces prior turns.

The Claude Cookbook demo (March 20, 2026) showed the same shape with a 180,000-token trigger. Compaction fired at turn 4, after the agent had read eight research files of about 27,000 tokens each. A summary of about 2,783 tokens replaced all prior turns, and context stood at 5,635 tokens on turn 5. The agent went on to complete its task.

Amara's worry is partly right, since the summary keeps substance in compressed form and loses verbatim detail from those files.